**Prompting for updates only when they're missing**

Someone watching a Claude agent work through file after file has no evidence of progress if each step is a bare tool call. Asking for an update at every step isn't the recommended fix. Anthropic advises waiting until several steps in a row have displayed nothing to the user and sending one short-lived request then. On the Claude API that request is a turn-scoped system message, which holds until the next user message. Combined with a silent-step counter, it forms the beta pattern of reminding a quiet agent to send progress updates.